**How settled is the send-the-user-to-a-web-page feature?**

Dmitri leads a platform team planning next year's work on an in-house MCP server. He wants the server to point people to a web page to finish a checkout, and before committing he asks two things: when did this ability enter the protocol, and can he expect it to stay exactly as it is?

The feature is URL mode elicitation in the Model Context Protocol, which lets a server direct users to an external URL for an interaction that must not pass through the MCP client. It was introduced in the `2025-11-25` version of the MCP specification. As of version 2026-07-28, the specification still warns that its design and implementation may change in future protocol revisions.

Dmitri can build on it, while planning to recheck his implementation against each new revision. His server must also send URL mode requests only to clients that support that mode.